Transcript text reaches the database in the Zoom plugin's Linux transcription bot example (anthropics/knowledge-work-plugins) through `save_to_database(text, timestamp)`, after the text and its confidence value have been printed with a `[TRANSCRIPT]` prefix. Both values are fields, `text` and `confidence`, of a JSON message that AssemblyAI sends over the WebSocket and that `AssemblyAIClient` parses with `json::parse(message)`. The printing and saving happen under one condition only: the message's `message_type` must equal `"FinalTranscript"`.

```cpp
if (result["message_type"] == "FinalTranscript") {
```